For a weekend hackathon, two students are building a flashcard generator in plain JavaScript. They planned to hand-write HTTP calls to Claude because they assumed Anthropic's library was only for TypeScript projects.

The Anthropic TypeScript SDK covers their case, since it provides access to the Claude API from either TypeScript or JavaScript. The package is named `@anthropic-ai/sdk`, and one command installs it:

```bash
npm install @anthropic-ai/sdk
```

With the package in place, they create a client with `new Anthropic()` and send requests through `client.messages.create(...)` in place of their own request code.

If the students later convert the flashcard project to TypeScript, they keep the same package. They only need to check their compiler version, because the SDK supports TypeScript 5.0 or later.